Claude's contribution to fixes at Semgrep goes beyond the fix itself, according to Staff Engineer Bence Nagy. "Claude provides additional detail on what developers need to check after implementing a fix and how to adapt other parts of their project," he said in Anthropic's case study, which names Claude 3.7 Sonnet elsewhere but not in this remark. The case study says this approach prevents a common problem in which fixing a vulnerability breaks existing functionality.